**Our platform team publishes an internal plugin marketplace for Claude Code. Since it's sanctioned by our company, it isn't "third-party", right?**

In Claude Code's terms, it is third-party. The tier comes from the marketplace's name, not from who at your company approved it. Official marketplaces carry one of Anthropic's official names, such as `claude-plugins-official`, and community marketplaces carry one of Anthropic's community names, such as `claude-community`.

Every other marketplace falls into the third-party tier. That includes one your own organization publishes and one a coworker puts together. As with plugins from any tier, what you install from it can run code with your user privileges, so review a plugin before installing it.